Cursor advancement without events keeps an MCP client's persisted `cursor` (its position in the event stream) inside the upstream's retention window when nothing is happening. SEP-3415 (MCP Events extension, Final, created 2026-10-05) gives each mode a carrier. Every poll response includes `cursor`, even when `events` is empty. In push, the heartbeat includes it. In webhook delivery, each `events/subscribe` refresh response includes it, as the same watermark found in delivery payloads, never ahead of unacknowledged events. All three values are safe to persist, just like a cursor taken from a delivered event.